Grace maintains the onboarding checklist at an accounting firm. One item walks every new hire through setting up `@Claude` in Slack individually before using it in team channels, and she wants to know whether it still belongs there.

With Claude Tag, which replaced the earlier Claude in Slack, that per-user setup no longer applies. Setup happens on the admin side: an Owner does it once, starting at `claude.ai/admin-settings/claude-tag`, pairing the workspace and adding the connections Claude needs. The New version begins with no access of its own, and an admin sets what it can reach in each channel.

Grace can drop the item for channel use. Linked accounts still serve a purpose, though: people who already linked claude.ai keep that connection, and it powers their one-to-one direct messages with Claude.